**Readable data can surface in replies and tool output**

Whatever an agent has permission to read, it can repeat, either in the reply it writes or in the output of a tool. Tightening the configuration shrinks the overall risk without bringing it to zero. The practical rule is about placement: anything that must never leave the sandbox does not belong there in the first place. This limit applies to the security settings of Claude Managed Agents, a beta feature.